`pause_turn`, the Claude API stop reason for a server-side tool loop at its iteration limit, can be resumed in Python with a capped loop. The cap of 5 prevents infinite loops, and a turn that remains paused raises an error.

```python
for _ in range(5):
    if response.stop_reason != "pause_turn":
        break
    messages.append({"role": "assistant", "content": response.content})
    # once a response has a container, also pass container=<last container.id>
    response = client.messages.create(
        model="claude-opus-5-6", max_tokens=16000, messages=messages, tools=tools
    )
if response.stop_reason == "pause_turn":
    raise RuntimeError("giving up: turn still paused after 5 resumes")
```